**`glob`, `grep` and `read` tool configs in `anthropic_beta_bedrock_agent`**

The `glob`, `grep` and `read` entries under `tools.agent_toolset_20260401.configs` belong to `anthropic_beta_bedrock_agent`, a data source in the public beta Anthropic Terraform provider that retrieves a Managed Agents agent on Amazon Bedrock. All three entries share one shape, made of exactly two read-only attributes. The first, `enabled`, is a Boolean. The second, `permission_policy`, is a nested Attributes value holding the permission policy for tool execution.

```
tools.agent_toolset_20260401.configs.glob
tools.agent_toolset_20260401.configs.grep
tools.agent_toolset_20260401.configs.read

enabled            (Boolean)
permission_policy  (Attributes)
```